**Q: Cleaning up the Python bot from Anthropic's customer support agent guide. `get_quote` shows up twice in `config.py`, once in `TOOLS` and once as a function. Can I delete the function as a duplicate?**

Keep both, because they do different jobs. The entry in `TOOLS` is a tool definition for Claude's client-side tool use, and it performs no calculation. It only signals to your application that the tool should be used with whatever arguments Claude specifies. The Python function is the part that produces the number:

```python
def get_quote(make, model, year, mileage, driver_age):
    """Returns the premium per month in USD"""
    time.sleep(1)
    return 100
```

When the response ends in a `tool_use` block, the chatbot reads its name and input and calls this function. Without the function, nothing would compute a premium.